When `drawImage` or `drawWebView` fails in a Zoom App that renders a virtual camera overlay, timing may be the cause. CEF, which this rendering mode relies on, needs time to initialize, and draw calls issued too early can fail. Retrying with exponential backoff is the fix recommended by the `zoom-apps-sdk` skill in the partner-built Zoom plugin, which lists these CEF quirks among its key learnings about camera mode.